**Can I turn off Transcripts but keep Sealed Safety Data flowing?**

Yes. A workspace in Enterprise Frontier Safeguards (EFS), in beta on Claude Platform, can stop delivering Transcripts and Safety Cases to your Amazon S3 bucket without retiring the bucket. In the Claude Console, go to **Safety Case and Transcript storage** and choose **Not copied to your storage**. Because the bucket is still in use for Sealed Safety Data in this case, stop there: the later steps for a full retirement, such as deleting the storage destination or removing Anthropic's access, should be skipped.